**I'm doing the manual GitHub Enterprise Server setup for Claude Code and assumed I'd need the webhook URL before saving the form. I can't find it anywhere. Where is it?**

It doesn't exist yet. Claude generates the GitHub App's webhook URL when you save the connection, so the order is the reverse of what you expected.

1. Fill in the manual form and click **Add configuration**.
2. Open the connection's **More options** menu.
3. Select **Copy webhook URL**.
4. Paste the URL into the app's webhook settings on your GitHub Enterprise Server (GHES) instance.

In those webhook settings, use the same webhook secret that you entered in the Claude form. These steps belong to the **Add manually** path, used when a network blocks the guided redirect. GHES support requires a Team or Enterprise plan.